**My code treats `max_tokens` and `pause_turn` as one "unfinished" case and resends the original request for both. Fine?**

No, these two Claude Messages API stop reasons need separate branches.

`max_tokens` means the response hit the output limit you set and was cut off. When that happens during tool use, retry the request with a higher `max_tokens` value rather than the same one.

`pause_turn` can appear when you use server tools such as web search. Here the paused response is something to keep: pass it back as-is, with no edits, in a subsequent request so the conversation continues. Resending only the original request leaves that paused response out.